# Decision guide: rename, group, archive, or delete a session

The Claude Code VS Code extension saves each conversation as a session. You tidy sessions in the sessions list, which opens from the Claude icon in the Activity Bar.

| Goal | Action |
| :- | :- |
| Give a session a clearer name | Hover over it and click the rename icon |
| Keep related sessions together | Right-click it and add it to a new or existing group |
| Set it aside reversibly | Hover over it and click the archive icon |
| Remove it for good | Right-click it and select **Delete...** |

**Archive when you might want the session again.** To restore it, switch off any filters, expand **Archived sessions**, hover over the session, and click **Unarchive session**. Archiving isn't long-term storage: Claude Code's automatic cleanup deletes sessions after 30 days by default, archived ones included.

**Delete only when you're certain.** A delete can't be undone. It works on sessions that aren't open in a chat, and it needs the **New Look** setting and Claude Code v2.1.339 or later.

**Group sessions that should stay out of the archive.** After 14 days with no activity, a session is archived automatically unless it is open, unread, or in a group. The `archiveInactiveSessions` setting changes that number of days or disables automatic archiving.

To move several sessions together, `Cmd`-click (Mac) or `Ctrl`-click (Windows/Linux) each of them and right-click the selection. The right-click menu also takes a session out of its group, and its labels vary with the **New Look** setting. Right-click a group's header to rename or delete the group; deleting it sends its sessions back to the ungrouped list.